**Pre-warming the Claude API prompt cache with matching settings**

A pre-warm is a Claude API request sent with `max_tokens: 0` before real traffic arrives. The API runs prefill, writes a cache entry at the `cache_control` breakpoint, and returns without generating a reply. The first real request can then read that entry instead of paying the latency of a cold write.

Prompt caching is a prefix match on the rendered prompt, and the rendered prompt includes more than the visible text. The thinking setting and the effort setting are both rendered into it. A pre-warm whose `thinking` or `effort` differs from production can therefore produce a cache entry that no real request ever hits.

For traffic that uses adaptive thinking, the remedy is to copy the values exactly. If production calls use adaptive thinking at high effort, the Python SDK pre-warm looks like this:

```python
client.messages.create(
    model="claude-opus-5-6",
    max_tokens=0,
    thinking={"type": "adaptive"},
    output_config={"effort": "high"},
    system=[{
        "type": "text",
        "text": SYSTEM_PROMPT,
        "cache_control": {"type": "ephemeral"},
    }],
    messages=[{"role": "user", "content": "warmup"}],
)
```

The two settings shown are examples, and the correct values are whatever the real requests send.

An entry written this way expires like any other, because the time to live (TTL) still applies. Keeping it available across an idle period means repeating the warm call at least every 5 minutes for the default cache, or choosing the 1-hour TTL with `ttl: "1h"`.

Earlier code often used `max_tokens: 1` for the same purpose. The zero-token form supersedes that trick: it leaves no one-token answer to throw away, bills no output tokens, and makes the purpose of the call unambiguous.